**The assistant message returned for an image request**

The assistant message that the Claude Messages API returns for a request with an image has the regular shape: `role` is `assistant`, and `content` holds a `text` block. In one sample on `claude-opus-5-6`, the request held a sunset illustration and the question "What is in the above image?". The `text` block described the scene, and the message included these fields:

```json
{
  "model": "claude-opus-5-6",
  "stop_reason": "end_turn",
  "stop_sequence": null,
  "usage": {
    "input_tokens": 1030,
    "output_tokens": 350
  }
}
```